**How to edit your prompt and hear the result in Claude Code's screen reader mode**

These steps apply when screen reader mode is on, for example through `"axScreenReader": true` in your user settings file.

1. **Check what you've written.** Run your screen reader's read-current-line command. Claude Code keeps the terminal cursor on the input caret, so the command reads the prompt you're editing.

2. **Type and correct at the end of the line.** When you add characters or press `Backspace` at the end of the input line, Claude Code writes only the characters that change, and those are all your screen reader echoes.

3. **Remove larger pieces.** Claude Code announces the text that these shortcuts delete:
   * A word: `Ctrl+W` or `Alt+D`, plus `Option+Delete` on macOS and `Ctrl+Backspace` on Windows
   * Back to the start of the line: `Ctrl+U` or `Cmd+Backspace`
   * Forward to the end of the line: `Ctrl+K`

4. **Switch permission mode.** Press `Shift+Tab` to cycle through the permission modes. Claude Code announces the one you arrive at, such as `[plan mode on]` or `[accept edits on]`. The announcement is printed a single time and later redraws don't repeat it. A mode change made with a command, such as entering plan mode with `/plan`, isn't announced.

5. **Answer a yes-or-no question.** In this mode there is no two-option menu to move through. Type `y` or `n` at the prompt and press Enter. The full words `yes` and `no` are accepted too.